**We have two organizations on Claude Platform, and a maintenance script that runs with the second one's credentials. Can it manage user profiles that the first one created?**

Give the script credentials for the organization that created those user profiles, and use the same ones you created them with. That applies to all three management tasks: checking whether Anthropic has restricted or banned a profile, updating it, and deleting it.

The script also needs each profile's ID, the value beginning with `uprof_` that you stored when you created the profile for that end customer. With profiles spread over two organizations, pair each stored ID with the credentials of the organization it came from.